**We paired our Slack workspace, so I assumed Claude Tag was live. One mention got a notice starting "Claude isn't on in this channel yet". What's wrong, and what if there's no reply at all?**

Pairing alone doesn't turn Claude Tag on. A notice beginning "Claude isn't on in this channel yet" means the Launch Claude Tag step of setup isn't finished. An Owner of your Team or Enterprise organization can go to `claude.ai/admin-settings/claude-tag`, click **Resume setup**, and finish by clicking **Launch Claude Tag**.

Silence is a different problem: no reply at all means the channel isn't covered. In that case, open `claude.ai/admin-settings/claude-tag`, find **Claude's access**, select the **Channels** tab, and check that the Slack workspace appears there.